Adalat AI, a legal-tech nonprofit working with courts in India, runs a WhatsApp helpline in which Claude summarizes court orders and translates them for litigants. At the time of Anthropic's case study of the organization, the helpline supported English, Hindi, Kannada, and Malayalam. The case study reported two plans for the future: widening language support to 10 or more Indian languages and deepening integrations with state court systems.